`make launch` and `make launch-local` are the make targets that start a custom project in Anthropic's archived Long-Horizon Coding Agent Demo (anthropics/riv2025-long-horizon-coding-agent-demo). Each takes the project's name through the `PROJECT_NAME` variable, which the agent uses to find its build plan under `prompts/`. In the commands below, `myapp` is only a placeholder for your own project name.

```bash
# Via make
make launch PROJECT_NAME=myapp

# Or override just the variable
make launch-local PROJECT_NAME=myapp
```